**Q: Never touched Claude Managed Agents before. Given a client and an environment, what's the smallest Python that ends with a session I can print?**

Two calls do it: create the agent, then start a session that references it.

```python
agent = client.beta.agents.create(
    name="Coding Assistant",
    model="claude-opus-5-6",
    tools=[
        {
            "type": "agent_toolset_20260401",
            "default_config": {"enabled": True, "permission_policy": {"type": "auto"}},
            "configs": [
                {"name": "web_fetch", "enabled": False},
                {"name": "web_search", "enabled": False},
            ],
        },
    ],
)

session = client.beta.sessions.create(
    agent={"type": "agent", "id": agent.id, "version": agent.version},
    environment_id=environment.id,
    async_tools={"type": "enabled"},
)
print(session.id, session.status)
```

The returned session exposes `id` and `status`. This agent has both web tools off and uses the `auto` permission policy, under which a tool call can pause for your approval. In production, move the first call into setup and reuse the stored agent ID.